A recipe-planning app sends its requests through the Claude Messages API. To try the newer model, its developer changes a single string in a config file, the model ID, and ships to staging. Requests that succeeded an hour earlier now come back as 400 errors.

This can happen when moving to Claude Opus 5.6: a request that works on the current model may break one of the new model's rules. The developer should work through the Claude Opus 5.6 migration guide, which lists the changes and a checklist for each starting model. For example, Claude Opus 5.6 can return a 400 error when `messages` ends with a prefilled assistant turn.

That guide covers Messages API code only. A team running Claude Managed Agents follows a separate set of steps for moving an agent to a new model.